Someone who wants Claude to have skills for NetSuite insights and workflows can find a plugin for that purpose in the Claude marketplace. The marketplace sums up its scope as "NetSuite skills for insights and workflows across your business," and the skills it includes range from finance and accounting to inventory and workforce tasks. That plugin is called NetSuite SuiteSkills, and its address is claude.com/marketplace/plugins/netsuite-suiteskills.